Claude Fable 5.1 and Claude Fable 5 are earlier Fable models on Claude Platform. Each provides a context window of 1M tokens and a max output of 128K tokens. Their base price is $10 per million input tokens and $50 per million output tokens. That is higher than the price of the latest Fable model, Claude Fable 5.2, which costs $8 per million input tokens and $40 per million output tokens with the same context window and output limit.